`by_asset` and `by_code` are the two downtime rankings in the `downtime` key of `pulse_model.json`, used by the morning-plant-pulse skill in Claude for Manufacturing. The skill always shows both. Entries carry `rank_minutes` and `rank_events`, and ranks run 1, 2, 2, 4. `by_code` never holds `Other` or a blank code, so the page first states `uncoded_events` out of `events` as a finding in its own right. A stop that is still ongoing counts as an event but contributes no minutes.